Answers resolved to human-readable values are what Claude receives when it reads submissions from an organisation's Oneteam Employee Experience Platform. Finding out which forms and surveys exist is also possible, because Claude can list both. The tools `get_form_submissions`, `list_surveys` and `list_forms` are part of the Oneteam connector, the Claude marketplace integration that provides these forms and surveys features.